When an author or other copyright owner believes that a Claude user is infringing their work, the step available is to report it to Anthropic. The legal frameworks that govern the response are the Digital Millennium Copyright Act (DMCA) of the United States or whichever local copyright laws apply, together with the EU Digital Services Act. Anthropic takes the appropriate action under those laws after receiving the report, which is called a notice of alleged copyright infringement.